For a ferry operator's timetable assistant, a developer wants one copyable string that identifies a certificate signer, and has started writing a small script to clean up OpenSSL's output.

A single pipeline does it when replacing the certificate authority (CA) of a server certificate supplied for a Claude Enterprise MCP tunnel. In a terminal with OpenSSL 3, change to the directory holding `ca.crt` and run:

```bash
openssl x509 -in ca.crt -noout -fingerprint -sha256 | cut -d= -f2 | tr -d : | tr A-F a-f
```

`openssl x509` prints the SHA-256 fingerprint. `cut -d= -f2` drops the label before the equals sign, `tr -d :` removes the colons, and `tr A-F a-f` lowercases the hex digits. To record the old CA, use the `ca.crt` that signed the deployed `tls.crt`; an Owner later revokes the CA with that fingerprint.